**Briefing: where the merchant agent's numbers come from**

*Subject: the reference merchant agent in anthropics/commerce-agents, which assists the operator of a business.*

**Figures in text.** The agent's prompt carries a rule that any figure it writes comes from a tool result in the current conversation. This is a prompt rule, and eval cases grade whether it is followed.

**Figures on cards.** For the `present_metrics` component, code does the checking. `resolve_metrics` in `merchant_agent/enrichment.py` joins every picked metric from the snapshot, a queried series, a campaign or a recorded analysis. A pick that matches none of these is dropped with a note. As a result, no metrics card shows a figure that the model authored.

**How tool results arrive.** Each tool result is returned inside `MERCHANT_FENCE`, defined in `merchant_agent/fencing.py`. The agent shares the mechanisms in `commerce_common/`, while its executor, gates, tools and prompt are specific to it.

**Figures from SQL.** When the optional analysis delegate, registered as `run_analysis`, queries the backend, responsibility is split. `check_analysis_sql` rejects a statement before execution unless it is a single SELECT with no comments. The backend owns the read-only role and the scoping to one merchant. A single query is limited by `analysis_query_timeout_s` and by `cap_analysis_table`, which applies `max_analysis_rows` and `max_analysis_table_chars`. The run as a whole is limited by `analysis_timeout_s`, `max_analysis_iterations` and `max_delegate_calls_per_turn`.

**Scheduled digests.** A digest is not produced by a separate agent. The script `merchant-agent/managed-agents/scheduled-digest/run_morning_digest.py` runs one headless turn of the same merchant agent.